**Welcome letter to a new engineer: how our Claude agents report what they are doing**

Hi Tomás,

Before you touch the agent dashboard, here is some background on progress updates, a beta feature of the Claude API. A progress update is a short note that Claude writes between tool calls.

Where the note lands depends on the model. These models put it in a `thinking` block:

- `claude-fable-5-2`, `claude-fable-5-1`, `claude-fable-5`
- `claude-mythos-5-2`, `claude-mythos-5-1`
- `claude-opus-5-6`, `claude-opus-5-5`
- `claude-sonnet-5-6`, `claude-sonnet-5-5`

Any model outside that list writes the same kind of note as a `text` block. Three of the listed models use both types. Claude Opus 5.6, Claude Sonnet 5.6 and Claude Sonnet 5.5 keep brief remarks as `text`, and only a note longer than a sentence or two becomes a progress update. Our dashboard therefore reads both block types.

Your first test run will probably show blank updates. The thinking `display` setting controls their content, and its default on these models is `"omitted"`, which returns update blocks empty. With `"updates"` you get the text. With `"summarized"` you also get text, but nothing separates an update from Claude's reasoning. With `"titles"` an update block holds one thinking title at most.

The value `"updates"` works only alongside the `thinking-display-updates-2026-08-18` beta. Leave the beta out and the API answers with a 400 `invalid_request_error`, the same error that an unknown `display` value produces, so check the beta before you hunt for a typo. For our Amazon Bedrock (bedrock-runtime) deployment, the beta goes in the `anthropic_beta` array of the request body.

Welcome aboard,
Ines